**Q: A few teams in our Slack Enterprise Grid installed the Claude app in their own workspaces. I was going to uninstall those for a clean slate before the org-wide install for Claude Tag. Good idea?**

No, don't uninstall them. Uninstalling the Claude app from a workspace deletes that workspace's Claude data. Leave the existing installations in place and have a Slack Org Owner or Org Admin choose **Add to Slack > Install to entire organization** on the Claude for Slack listing anyway, while signed in to one of the Grid's workspaces. After that installation, the app gets added from the Slack organization admin dashboard to each workspace where people will use Claude.